An organization that wants to pay for its Claude API usage after the fact, without buying credits in advance, needs to contact Anthropic's Sales team. The same team handles requests for custom rate limits and hands-on support. Once Sales has set up an invoicing arrangement for the Claude Console organization, billing happens each month in arrears. This alternative to prepaid usage credits is called monthly invoicing.